**Import fails on a NOT NULL column for posture access activities**

*We load `compliance_api_accessed` activities into a table where `organization_uuid` is required. Rows from our Security posture job get rejected. That job uses a Compliance Access Key for the parent organization. Corrupt data?*

The data is correct, and the column should allow `null`. When a key for the parent organization reads Security posture results through the Compliance API, the recorded activity has `organization_uuid` set to `null`. The field that names the organization read is `url`.

The endpoint takes the organization in its path, one organization per call:

```
/v1/compliance/organizations/91012d09-e48b-438e-a489-1bebfd8fa6f9/security_posture
```

If your table needs a required value for the linked organization that was read, add a column for it and fill it from the activity's `url`.